Zoom User Authorization OAuth issues two tokens with different lifetimes. The access token lasts 1 hour. The refresh token's lifetime varies: the OAuth guide in the Zoom plugin, a partner-built Claude plugin in anthropics/knowledge-work-plugins, says that about 90 days is common for some user-based flows, and it tells developers to treat that figure as changeable behavior.